Usage metrics in Claude Code usage analytics cover the current calendar month. At the beginning of each month they reset. For following trends over time, the historical data visualization shows data at daily granularity. A team member's total lines of code accepted, for example, reflects only the current month and resets when the next month begins.